**Q: I'm new to this. How can I tell that a connected Claude Tag gateway really works from a channel all the way through?**

The README of the Claude Tag gateway sample (anthropics/claude-tag-wif-gateway-sample) describes an end-to-end test. Start a new thread in a channel under the scope whose Access bundle holds the gateway, and ask the following, with your address in place of the placeholder:

"@Claude call GET /list-services on https://gateway.example.com and tell me what it returns"

Then open the gateway's authorization log and confirm that it shows an accepted token whose subject mapped to the principal you expected. Rejection of wrong audiences, issuers, signatures and expired tokens is what the sample's test suite covers.